**Waiting for long-running code in Code Mode**

Waiting is one of the two ways that Claude Code handles a long build or test in Code Mode, the experimental feature in which Claude writes JavaScript that makes tool calls. The other way is background execution. When Claude waits, it answers only once the code has finished, and the code is stopped after ten minutes. In Manual and `acceptEdits` permission modes, time you spend at a tool's permission prompt is left out of the ten minutes. Versions before v2.1.328 counted that time.